Training an image classifier for a bird-watching app takes many minutes. The developer would like Claude to hear about each finished stage without concluding that training is over.

Async tools on the Claude Messages API cover this with late results. A late result is any `tool_result` for a call that is sent after the call's first result. If it carries `status: "running"`, it is a progress update and the call remains open. Any other late result is the final result, which ends the call.

After a first result with `status: "running"`, a progress update looks like this:

```json
{ "type": "tool_result", "tool_use_id": "toolu_01", "content": "Stage 2 of 5 done.", "status": "running" }
```

The last block omits the status:

```json
{ "type": "tool_result", "tool_use_id": "toolu_01", "content": "Training finished." }
```

Late results work for custom tools on Claude Opus 4.8 and newer models. On an older model, they cause a 400 error.